**Q: I've contributed to MCP for a while. Can I skip the working group and ask the Core Maintainers to sponsor my SEP directly?**

A: That path exists, but don't count on it. In general the Core Maintainers of the Model Context Protocol will not sponsor Specification Enhancement Proposals (SEPs), and the usual case for their sponsorship is a proposal that comes from the Core Maintainers themselves.

When they do agree to sponsor one, they designate a single Core Maintainer to represent them. Separate approval from a working group is not required, though the designated Core Maintainer still consults the working groups relevant to the proposal. For your own idea, the standard route is sponsorship by the working group whose scope it falls in.